**What credential creation does not check**

Creating a credential in a Claude Managed Agents (beta) vault stores exactly what you supplied. It does not test whether the secret is valid. This applies to every credential type, MCP and environment-variable alike: validation does not happen until session runtime. A successful create response therefore shows only that the credential was saved, and says nothing about whether the remote service will accept it.